An access administrator receives a request from a junior engineer who wants to link Claude to the company's asset graph. The administrator has one question before answering: whose rights apply when Claude looks something up or changes a rule on the engineer's behalf?

The JupiterOne listing in the Claude marketplace answers in one sentence: "Every action runs with your existing JupiterOne user permissions." JupiterOne is the platform that maps cloud resources, identities, devices and vulnerabilities into a queryable graph, and the connector lets people work with that graph in natural language.

Because the statement covers every action, it applies both to reading, such as running a J1QL query against the asset inventory with `execute-j1ql-query`, and to changes, such as `create-dashboard` or `update-inline-question-rule`. To judge the request, the administrator reviews the permissions that the engineer's JupiterOne user already holds.